A security-minded developer asks two questions about sandboxing on Windows. If an app deletes and recreates its embedded browser data folder, can a sandboxed command suddenly read it? And are all such folders protected?

For the first, Anthropic Sandbox Runtime (Windows alpha) never places a path matched by its exclusion list beneath a directory that the profile read grant covers whole. An excluded file or directory that is deleted and created again, or swapped in by a rename, does not become readable.

For the second, no: the list matches what it names and nothing deeper. Its embedded browser rules cover `EBWebView` and `<exe>.WebView2\EBWebView` directly inside an application's directory under `%LOCALAPPDATA%\Programs` and `WinGet\Packages`. A nested `Programs\Vendor\App\EBWebView` is not matched, and it is readable if `Programs\Vendor\App` is granted whole.